**Q: Our team prefers FIXME comments. Can we let agents use our own style instead of the markers in the Claude Code Migration Kit's rulebook?**

The kit's rulebook template, `templates/RULEBOOK.md`, says not to vary the format. Every deferred decision must carry one of three greppable markers. `TODO(port):` flags an open question, `PERF(port):` flags a slow but faithful translation, and `BUG(port):` flags a defect reproduced from the original code. In addition, `SAFETY:` appears on every use of the escape hatch, the one sanctioned outlet for translations that can't be expressed safely.

The format is fixed because these markers are the work queue for later steps of the migration. The template's wording is that "the format is load-bearing, do not vary it."